**Hourly limit on scheduled runs in Claude Code**

Scheduled runs, meaning runs of a Claude Code cloud scheduled task that its schedule trigger starts, are limited to 100 per hour for your account. One-off runs set for a specific future time count toward the 100. A run over the limit waits until the limit resets. This hourly limit is separate from subscription usage and has no overage. Cloud scheduled tasks are in research preview, so their limits may change.